# Which request lists Message Batches on your platform?

List Message Batches, a beta-reference endpoint of the Claude API, ends in the path `/v1/messages/batches` on each of three platforms. The host, the authentication and the place where a workspace ID appears are what differ.

**If you call the Claude API directly,** use `api.anthropic.com` and put your API key in the `Authorization` header:

```bash
curl https://api.anthropic.com/v1/messages/batches \
    -H 'anthropic-version: 2026-10-21' \
    -H "Authorization: Bearer $ANTHROPIC_API_KEY"
```

**If you use Claude Platform on AWS,** the host contains your region, curl signs the request with SigV4 using AWS credentials, and the workspace ID travels in a header:

```bash
curl https://aws-external-anthropic.$AWS_REGION.api.aws/v1/messages/batches \
    -H 'anthropic-version: 2026-10-21' \
    --aws-sigv4 "aws:amz:$AWS_REGION:aws-external-anthropic" \
    --user "$AWS_ACCESS_KEY_ID:$AWS_SECRET_ACCESS_KEY" \
    -H "x-amz-security-token: $AWS_SESSION_TOKEN" \
    -H "anthropic-workspace-id: $ANTHROPIC_AWS_WORKSPACE_ID"
```

**If you use Google Cloud (Anthropic managed),** both the project and the workspace ID are part of the URL, and an access token printed by gcloud serves as the bearer token:

```bash
curl https://claude.googleapis.com/v1/projects/$ANTHROPIC_GOOGLE_CLOUD_PROJECT/locations/global/workspaces/$ANTHROPIC_GOOGLE_CLOUD_WORKSPACE_ID/invoke/v1/messages/batches \
    -H 'anthropic-version: 2026-10-21' \
    -H "Authorization: Bearer $(gcloud auth application-default print-access-token)"
```

All three commands send `anthropic-version: 2026-10-21`. That header is one of three optional ones that the endpoint accepts. The others are `anthropic-workspace-id`, a string like `anthropic-version`, and `anthropic-beta`, which is an array of `AnthropicBeta` values. Among the commands above, only the AWS one uses `anthropic-workspace-id`, and none of them sends `anthropic-beta`.